**SNOMED CT Terminology: lookup, validation, subsumption and navigation**

The SNOMED CT Terminology connector lets Claude work with concepts in the SNOMED CT clinical terminology in several ways. It looks up a concept by code or by name. It validates that a code exists and is active. It tests subsumption, meaning whether one concept falls under another. It also navigates the hierarchy, reaching a concept's ancestors, children and descendants.